**How to ship one Python module to both Kubernetes and VMs under Idira SWA**

Suppose the same application runs in pods and on virtual machines, with the Idira Secure Workload Access (SWA) Agent on every host. It reaches the Claude API through Workload Identity Federation using a token provider: a function that fetches a JWT-SVID (a short-lived JWT carrying the SPIFFE ID) from the agent. The code names no socket path, so the platform difference sits in deployment settings.

**1. Write the client.** Run `pip install spiffe` for the third-party library, then combine its `JwtSource` with the Anthropic Python SDK's `WorkloadIdentityCredentials`:

```python
import os
import anthropic
from anthropic import WorkloadIdentityCredentials
from spiffe import JwtSource

AUDIENCE = "https://api.anthropic.com"
jwt_source = JwtSource()


def fetch_jwt_svid() -> str:
    return jwt_source.fetch_svid(audience={AUDIENCE}).token


client = anthropic.Anthropic(
    credentials=WorkloadIdentityCredentials(
        identity_token_provider=fetch_jwt_svid,
        federation_rule_id=os.environ["ANTHROPIC_FEDERATION_RULE_ID"],
        organization_id=os.environ["ANTHROPIC_ORGANIZATION_ID"],
        service_account_id=os.environ["ANTHROPIC_SERVICE_ACCOUNT_ID"],
        workspace_id=os.environ.get("ANTHROPIC_WORKSPACE_ID"),
    ),
)
```

The credentials object receives five arguments: the provider, three IDs looked up by indexing `os.environ`, and `workspace_id`, looked up with `os.environ.get("ANTHROPIC_WORKSPACE_ID")`.

**2. Set the socket for each platform.**

| Platform | `SPIFFE_ENDPOINT_SOCKET` |
| --- | --- |
| Kubernetes | `unix:///tmp/swa-agent/public/api.sock` |
| VMs and bare metal | `unix:///run/swa-agent/api.sock` |

**3. Add the mount in Kubernetes.** The application container needs `/tmp/swa-agent/public` mounted at the same path through a `hostPath` volume.

**4. Restrict the socket on both platforms.** A process that can fetch the workload's JWT-SVID can act as the workload on the Claude API, so limit which processes can reach the socket.

**5. Check the rules.** The default SPIFFE ID templates differ between Kubernetes and Unix hosts, and the federation rule that each deployment names must match that workload's SPIFFE ID.